Mei builds an internal dashboard for a support department, and its filter menus need every urgency level, closing reason, ticket kind, stage and tag that the team's Jira Cloud site knows about.

The jira-api skill in Anthropic's claude-tag-plugins repository gives one endpoint per list. Priorities and resolutions come from search endpoints, because their list-all endpoints are deprecated. Those two and the label list are paged.

```
GET /rest/api/3/priority/search      # priorities, paged
GET /rest/api/3/resolution/search    # resolutions, paged
GET /rest/api/3/issuetype            # all issue types
GET /rest/api/3/status               # all statuses
GET /rest/api/3/status/{idOrName}    # one status
GET /rest/api/3/statuscategory       # To Do / In Progress / Done
GET /rest/api/3/label                # all labels, paged
```

Status categories are rollups: they group statuses under `To Do`, `In Progress` and `Done`, which suits a three-column summary.